**Good-looking emails are useless if they land in junk. Does the Migma plugin for Claude do anything about spam folders or email law?**

It addresses both. Migma, an email marketing plugin listed on the Claude marketplace, includes deliverability checks, which its listing says help you stay out of spam. For the legal side, it provides consent and unsubscribe tools that help you follow email laws, with CAN-SPAM and GDPR named as examples. The word Migma uses in each case is "help": the checks help with avoiding spam, and the tools help you follow the laws. The listing does not phrase either one as a guarantee.